**I changed the Claude Tag settings so people without Claude accounts stop running up DM charges. How do I test that it took?**

Have a Slack member who hasn't connected a Claude account send Claude a DM. The reply depends on which control you used.

With **Allow direct messages** turned off, Claude answers "Your Claude admin has disabled sending direct messages to Claude."

Under either of the other two controls, Claude answers with a prompt to connect a Claude account. Those two are turning on the restriction toggle that limits who can use Claude, and turning off the workspace's **Enable Claude Tag in this workspace** switch (or **Respond in all channels** or **Respond in channels** on the **Slack** page).

In both cases nothing bills to your organization.